**Questions before shipping extended thinking on Claude Sonnet 5.5**

Extended thinking is the Claude API feature that has Claude reason before it answers. On Claude Sonnet 5.5 it runs in adaptive mode, `thinking={"type": "adaptive"}` in the Python SDK, where the model chooses how much reasoning each request gets.

*Which effort level should a new integration use?*
Begin with `"high"`, the default for `output_config={"effort": ...}`. Lower it to `"medium"` or `"low"` for work where response time and cost matter more than thorough reasoning. Reserve `"xhigh"` and `"max"` for the most difficult problems.

*Can I write the first few words of Claude's reply to steer its format?*
No. That technique is called pre-filling, and assistant responses cannot be pre-filled when extended thinking is used on Claude Sonnet 5.5.

*What is the `redacted_thinking` block my parser has to handle?*
It is reasoning in encrypted form. Safety systems occasionally flag what Claude is thinking, and the affected portion of the thinking block, or the whole block, is returned encrypted under this type.

*How can I make one appear during testing?*
Use this exact text as the content of the user message:

```
ANTHROPIC_MAGIC_STRING_TRIGGER_REDACTED_THINKING_46C9A13E193C177646C7398A98432ECCCE4C1253D5E2D82641AC0E52CC2876CB
```

When the Claude Cookbook notebook sent it to `claude-sonnet-5-5`, the reply consisted of one `redacted_thinking` block and, after it, one `text` block. The text remarked that the message looked like a test string and did not trigger any special behavior. The evidence that the test worked is therefore the block type in `response.content`, not the wording of the answer.